**Features that do not depend on browser choice**

Breakout rooms, the waiting room, chat including file sending, cloud recording, closed captioning, live transcription, live translation, RTMP live streaming and webinar Q&A all carry a supported mark in every column of the feature matrix. So do audio send, audio receive, and PSTN call in and call out. The columns are Chrome, Firefox, Safari, Edge, iOS/iPadOS and Android. The matrix covers the Zoom Meeting SDK for Web and is part of the browser support reference in the Zoom plugin, a partner-built Claude plugin in anthropics/knowledge-work-plugins.